**Who writes and who executes a phased multi-agent job**

A large job can be split across many agents, staged in phases and merged into a combined result, all without blocking the agent in charge. In Claude Managed Agents (beta), the agent authors the program that does this and the server carries it out in the background. Ending the agent's turn does not stop the work, and neither does moving on to another task. The program is a workflow, its execution is a workflow run, and the capability is named dynamic workflows.